Santiago, a build engineer at a robotics company, added an automated step that updates the organization's default Claude Code configuration. One run came back with HTTP 403, and his error handler, which listed only the 400 cases, printed "unknown failure".

The step calls `POST /v1/organizations/claude_code/managed_settings/rbac_group_default` in the Claude API. Besides its 400-level codes, this endpoint has one specific error with HTTP status 403: `sandbox_egress_restricted`. Like the others, it appears as the value of `error.details.error_code` in the response body. Santiago should read that field on a 403 and add a branch for `sandbox_egress_restricted`, while keeping a general path, since the endpoint can also return the standard HTTP errors.

This endpoint belongs to the Claude Code Managed Settings API, which is in beta and available to Claude Enterprise organizations only. It accepts an organization-level Admin API key with the `write:claude_code_managed_settings` scope and requires `anthropic-beta: ce-claude-code-managed-settings-2026-10-06`.